A marketing coordinator at a furniture retailer has been handed a spreadsheet of last year's orders and asked to say which campaigns worked. She has no idea yet what the columns hold or whether the numbers can be trusted. The explore-data skill in the data plugin of Anthropic's knowledge-work-plugins GitHub repository is built for this first step. It generates a comprehensive data profile of a table or an uploaded file, so that its shape, quality and patterns are understood before any analysis begins. She invokes it with the table name or file as the argument:

```
/explore-data <table_name or file>
```

The plugin is designed primarily for Cowork, Anthropic's agentic desktop application, and also works in Claude Code, where it installs with `claude plugin marketplace add anthropics/knowledge-work-plugins` followed by `claude plugin install data@knowledge-work-plugins`.